An HTTP 400 response to an attempt to archive a federation issuer in the Claude API is what happens when at least one non-archived federation rule still points at that issuer. Archiving those rules first, or recreating them against a different issuer, is the way forward. The check belongs to the Archive Federation Issuer endpoint, which acts on external OIDC identity providers that the organization has registered.